**A recurring task that now pauses for its owner**

Marcus runs a small online shop and uses Claude Code in the Desktop app for a scheduled task that tidies his inventory files. He was used to approving commands permanently and walking away. After an update, a permission request did not offer to save the rule on its own, and the task sat waiting for him.

This traces to how "Always allow" works. Claude Code 2.1.325 (November 13, 2026) changed it in Desktop, IDE and SDK hosts: a rule alone is offered only when saving that rule would allow the same command again. The release warned that a scheduled task which relied on such a rule can now wait for the user. Marcus should check his scheduled tasks after updating and answer any request that is holding one up.